**Q: Once the sample size script finishes without errors, what does Claude pull out of the results in the clinical-trial-protocol skill?**

On a successful run of `scripts/sample_size_calculator.py`, Anthropic's clinical-trial-protocol skill (life-sciences repository) has Claude read `waypoints/02_sample_size_calculation.json` and extract these items:

- the endpoint type
- the sample size per arm, `n_per_arm`
- the total sample size, `n_total`
- all input assumptions: `effect_size` and `std_dev` for a continuous endpoint or p1/p2 for a binary one, along with alpha, power and dropout
- the adjusted sample size that accounts for dropout

The extraction covers the assumptions that went in as well as the participant counts that came out.